One matter's files are off limits to work on another matter unless the `Cross-matter context` setting is `on`. With workspaces enabled, outputs go to `~/.claude/plugins/config/claude-for-legal/ip-legal/matters/<matter-slug>/`, and matter-specific context comes from `matter.md`. Should no matter be active, Claude is instructed to ask, and the user picks one or answers `practice-level`:

```
/ip-legal:matter-workspace switch <slug>
```

In-house users have workspaces turned off by default. These matter rules appear in the infringement-triage skill of the ip-legal plugin, in Anthropic's claude-for-legal repository.